Having a stronger model on call does nothing if the working model never asks it a question. That happened on October 7, 2026, when Anthropic ran the 198 GPQA Diamond questions twice per configuration: Claude Sonnet 5.5 and Claude Haiku 5.5 could reach Claude Opus 5.5, were given no prompt requesting consultations, and did not consult it once. Their differences from running solo, 1.0 and 0.5 points respectively, fell inside run-to-run noise. The feature left unused was Claude Platform's advisor tool, which had been added without further instructions.